Gauging market sentiment and positioning can draw on two kinds of evidence: the tone of news coverage for a given ticker, and options activity measured through options chains, put-call ratios and volume/open-interest ratios. Both are covered by the Alpha Vantage MCP Server, the Claude marketplace plugin that assigns news sentiment scores per ticker and analyzes those options figures.